The partner-built Zoom plugin's Scribe troubleshooting guide (anthropics/knowledge-work-plugins) recommends request-level logging for Zoom Scribe fast mode, the synchronous transcription mode. The fields are file name, file size, mime type, upstream elapsed time, and response payload size and top-level keys. They show whether the origin completed successfully while the browser or edge timed out. The guide adds that when nginx access logs show `499` and app logs later show `zoom_request_finished status: 200`, the transcription succeeded and only the browser-side request path was lost.